**Q: Half the Compliance API troubleshooting steps say "create a Compliance Access Key," and I can't find any way to do that. Am I missing something?**

Check whether your Claude Console organization has a parent organization. One without a parent is called standalone, and a standalone organization cannot create Compliance Access Keys (`sk-ant-api01-...`). Any error fix that requires such a key, like creating one with `read:compliance_org_data`, does not apply to you.

The Activity Feed remains available. Query `GET /v1/compliance/activities` with a Console Admin API key (`sk-ant-admin01-...`) that was created while the Compliance API was enabled. A key created while the API was not enabled lacks `read:compliance_activities` and gets a 403 `permission_error` on that endpoint.